**Getting an agent to pace its own spending**

A developer's data-cleaning agent on the Claude API sometimes explores far longer than a spreadsheet deserves. His workaround kills the process at a token count, which throws away half-finished work that has already been billed.

Task budgets fit better. A task budget is a token allowance that the model sees, so it paces itself across the task. That visibility makes it the budget control that saves money, unlike backstops such as a workspace spend limit, which only cap damage.

A task budget is advisory: it steers the model and does not stop it. The developer should therefore verify adherence by comparing actual token spend with the budget across sample jobs, while checking output quality too.

Task budgets are in beta, have a streaming requirement and are not available on every current Claude model, so he should confirm support first. The budget is set once, on the first request.